`runner_pool_restricted` tells a sync script that the Claude Tag API (beta, for Claude Enterprise organizations only) refused the environment setting because a restricted runner pool is involved. Only some members may use such a pool, and an organization owner chooses it in claude.ai. One rejected setting means that the API stores none of the settings in that request for the Slack channel or workspace. The script therefore sends the remaining settings again without the environment, and reports the environment difference to an organization owner.